**How to find the audit log types for Claude Models on Google Cloud (Anthropic managed)**

Suppose you administer a Google Cloud project and want a list of the audit log types that your Claude offering has. These steps lead you to it.

1. **Confirm the offering.** Claude Models on Google Cloud (Anthropic managed) is the option in which Anthropic operates the Claude API for your Google Cloud project. You use it if your requests go to `claude.googleapis.com`, or if your SDK client's name contains `GoogleCloud` (all lowercase in Go). A client name containing `Vertex` (again lowercase in Go) means the other offering, Google managed, where Agent Platform IAM roles grant access. These steps don't apply to it.

2. **Open the IAM reference.** IAM roles are how you grant access to an offering in Google Cloud. The audit log types for the Anthropic managed offering are listed together with its IAM permissions and roles, at https://platform.claude.com/docs/en/api/claude-models-on-google-cloud-anthropic-managed-iam-permissions.

3. **Use the same reference for related lookups.** It has three subjects: permissions, roles, and audit log types. The roles that grant access to this offering are `roles/claude.admin`, `roles/claude.user`, and `roles/claude.viewer`, so a question about roles and a question about log types both send you to this one address.

4. **Switch to the guide if you haven't made a request yet.** Getting started is the job of the offering's guide, at https://platform.claude.com/docs/en/build-with-claude/claude-models-on-google-cloud/anthropic-managed. It takes you through account setup and then through sending your first request.

Access to the two Google Cloud offerings is granted separately. A role assigned for one offering doesn't cover the other, even though both use Google Cloud credentials, including Application Default Credentials.